For auto mode to consider a person's reply alongside the question from Claude that prompted it, an app on the Claude Agent SDK for TypeScript labels the reply with its origin. Release 0.3.337 introduced this pairing. Text that no person typed must not carry the label, which looks like this:

```ts
origin: { kind: 'human' }
```